A new draft appearing in the working folder, ready for you to audit, is what Claude Cowork produces when your prompt mentions no particular file. To have an existing document changed instead, such as a variance commentary file for the close, you name that specific file in the prompt and Cowork edits it. Both outcomes follow from saying, or not saying, where the output goes.